A developer running Claude Managed Agents sessions on a self-hosted environment through Claude Platform on AWS cannot attach persistent memory to those sessions, and Claude Models on Google Cloud (Anthropic managed) has the same gap for self-hosted sessions. Apart from that case, both platforms offer the feature in beta, as do Amazon Bedrock and the Claude API. The feature in question is memory stores.